An intermittent crash is bothering Diego, who wrote a help-desk client for a Model Context Protocol (MCP) server. Usually a request for a prompt returns messages, but sometimes the reply reports no error and contains no messages either, and his loop over them fails.

His code assumes one shape where two are allowed. In MCP specification version 2026-07-28, a successful response to `prompts/get` is a `GetPromptResultResponse`:

```ts
interface GetPromptResultResponse {
  jsonrpc: "2.0";
  id: RequestId;
  result: InputRequiredResult | GetPromptResult;
}
```

A `GetPromptResult` holds the prompt's `messages`. An `InputRequiredResult` signals that the server needs additional input before the request can be completed, and it contains at least one of `inputRequests` or `requestState`. Diego should read `result.resultType` first, since that field tells the client how to parse the result. A finished prompt arrives with `"complete"`, and a call for more input arrives with `"input_required"`.